**No sign-off while tests are red**

Grace maintains a payments library. Claude Code sometimes wraps up while tests fail, and she pastes the same reminder each time. She wants the reminder to be automatic, for the main conversation and for subagents.

Claude Code `Stop` and `SubagentStop` hooks can control whether Claude continues. When her hook finds failing tests, it returns JSON with `decision` set to `"block"`, which prevents Claude from stopping, and a `reason` that tells Claude why it should continue:

```json
{
  "decision": "block",
  "reason": "The tests still fail. Fix them before you stop."
}
```

When the tests pass, the hook omits `decision`, and Claude is allowed to stop.

A block has limits. After stop hooks continue the turn eight times in a row, a count that resets on each tool call, Claude Code overrides the next block. A turn can also end despite a `Stop` block when Claude returns structured output matching a JSON schema.